**Q: I've used the Python Claude Agent SDK for a while and remembered it as ignoring my local Claude Code setup. After upgrading, my agent picks up my CLAUDE.md. What's going on?**

Since claude-agent-sdk 0.2, the SDK by default loads your user and project Claude Code settings, just as the interactive CLI does. Those include CLAUDE.md, MCP servers and hooks. To keep a run self-contained, pass an empty list as `setting_sources` in `ClaudeAgentOptions`:

```python
from claude_agent_sdk import ClaudeAgentOptions

options = ClaudeAgentOptions(
    model="claude-opus-5-5",
    allowed_tools=["WebSearch"],
    setting_sources=[],
)
```

With `setting_sources=[]`, those user and project settings aren't loaded. Leave the option out when you do want the agent to pick them up.